Every Monday, a script written by Ayesha, a workplace-tools engineer, opens tickets asking administrators to sign off on unchecked security items in their Claude organization. Some tickets come back with the note "I can't sign this, and neither can anyone else."

Her script reads the Compliance API's `GET /v1/compliance/organizations/{organization_id}/security_posture` and treats all unsigned items alike. The `status` field on each control distinguishes two cases for manual controls, which only a person can check. `not_attested` means that the control can be attested to but has no attestation (sign-off) in effect. `attestation_not_enabled` means that nobody in the organization can attest to it.

Tickets make sense only for the first case. In Python, over the parsed response:

```python
for control in posture["controls"]:
    if control["status"] == "not_attested":
        print("Needs sign-off:", control["display_name"])
    elif control["status"] == "attestation_not_enabled":
        print("Nobody can attest:", control["display_name"])
```